# `request_model` in the Rust MCP client

`request_model` is the helper that calls Claude in the Rust client of the Model Context Protocol (MCP) "Build an MCP client" tutorial, docs version 2026-07-28. Its signature is `request_model(&self, messages: &[Message]) -> Result<Vec<Value>>`: it takes the current history and returns the reply's content blocks untouched. The tools converted from the MCP server are included in every request, which lets Claude keep calling them across turns.

```rust
let request = MessagesRequest {
    model: MODEL_ANTHROPIC,
    max_tokens: MAX_TOKENS,
    messages,
    tools: &self.tools,
};
```